**Q: I'm new to all this. How do I get Salesforce working inside Claude? Do I install something myself, or does someone else have to?**

Setup for the Salesforce in Claude plugin starts with an owner of your Claude organization, so unless you hold that role, the first steps belong to someone else. The owner adds two things in a set order: the Salesforce connector first, and the plugin after it.

Your part is the sign-in. Each user logs in with their own Salesforce account, and the plugin works within the Salesforce permissions that the user already has. Before asking the owner, check your plan as well, since Salesforce in Claude is generally available on Claude Team and Enterprise plans.